**State model: the life of one reply bubble in a Claude Managed Agents client**

A chat bubble that shows an agent's reply while it is being written can be modeled as a small set of states. The model below applies to Claude Managed Agents, which is in beta. Event deltas are text fragments (`event_delta`) that preview a response before the finished, buffered `agent.message` event arrives.

**Previewing.** An `event_start` opens the bubble and each `event_delta` extends it. A bubble enters this state only on an open connection that passed `event_deltas[]`. If the connection was opened after the model request had begun, the in-flight event gets no deltas and the bubble skips this state. Session-level streams and session thread streams both follow that rule.

**Stalled.** Under load the server might shed deltas. The bubble then holds a contiguous prefix of the reply, and no more deltas come for that event.

**Disconnected.** When the stream drops, the missed deltas are gone, but the reply is safe. Reopen the stream and list the event history, which includes the buffered events emitted during the gap, among them the `agent.message` that the bubble was waiting for.

**Final.** The bubble shows the content of the buffered `agent.message`, which arrives complete even when deltas were shed. Text accumulated from deltas never qualifies as final output.

These states follow from the four limitations of previews. They are best effort, they are not replayed on reconnect, they cover only assistant text on one thread, and they are never persisted. The last limitation means that a bubble rebuilt from the event history starts in the Final state.